The `values.yaml` for a veterinary scheduling product still contains `setupTokenSecret: tunnel-setup`, although the team generated its own signing authority and has no such token. The engineer needs the chart to use the team's files instead.

This is the **Your own CA** option for an MCP tunnel in Claude Enterprise, deployed with Helm. First add the new certificate authority (CA) to the tunnel together with an Owner. Then hand it to the setup component, the part of the stack that sets up certificates, by replacing the whole `certificates` block:

```yaml
certificates:
  caSecret: tunnel-ca
```

Create the matching Secret from the directory that holds the `ca.crt` and `ca.key` to deploy:

```bash
kubectl -n mcp-tunnel create secret generic tunnel-ca \
  --from-file=ca.crt --from-file=ca.key
```

Substitute your install name for the `mcp-tunnel` namespace if you chose another. Anyone who can read that namespace's Secrets can read the CA key.